A backend developer tidied her projects last week, deleting several old folders. Today she tries to restart a Claude Code background session that lived in one of them, and the session refuses, reporting `<path> could not be resolved on disk` with her old folder's path filled in.

Because it arrives as a variant of the `Workspace not trusted` error, she first looks for a trust prompt to accept. The cause here is different: Claude Code couldn't find the session's directory on disk. From v2.1.281, this is also what appears when the directory was already gone before the session was started.

She can recreate the directory at that path, or start a new session from a directory that exists.